**Q: I assumed skill-creator's packaging script only runs in Claude Code, so I can't get a `.skill` file out of Claude.ai or Cowork. Is that right?**

No, packaging isn't tied to Claude Code. The skill-creator skill in the anthropics/claude-plugins-official repository says that its `package_skill.py` script, which bundles a skill folder into an installable `.skill` file, works anywhere with Python and a filesystem. On Claude.ai, Claude can run the script and you can download the `.skill` file that comes out. The skill's Cowork instructions say the same thing: packaging works there, because `package_skill.py` just needs Python and a filesystem.